A director once challenged Mei's weekly write-up because her conversion figure did not match the one on the company dashboard. She had copied it from a stale spreadsheet.

When Claude Cowork writes a metrics narrative, the account of what moved and why, it can work directly with her systems through connectors. Mei adds one connector for each tool she wants Claude to use, such as Amplitude or Databricks. She controls the permissions and the access. The Databricks connector addresses her problem most directly: it lets Claude query the metrics tables themselves, so the narrative cites the same numbers as the dashboards. If her analysis needs both Amplitude and Databricks, she connects both, since a connector is added per tool.